**Retry logic that hangs after resending a tool result**

A client that resends a tool result, for example after a network timeout, can block forever on self-hosted Claude Managed Agents 0.20.0 if it then waits for the session to report idle. The first attempt may have closed the call already, and an answer to a closed call might produce no such event. Duplicate approvals and denials carry the same risk. After any repeated answer, don't wait for `session.status_idle`.